# Troubleshooting briefing: GPU and import problems in scvi-tools

This briefing covers the diagnostics and fixes given in `environment_setup.md`, a reference file of the scvi-tools skill in Anthropic's Bio-Research plugin.

**First check.** After printing the `__version__` of scvi, scanpy and torch, call `torch.cuda.is_available()`. When a GPU is available, `torch.cuda.get_device_name(0)` reports which one it is, and `torch.cuda.get_device_properties(0).total_memory` reports its memory.

**Four common issues.**

| Issue | Cause | Fix |
|---|---|---|
| `CUDA out of memory` | GPU memory exhausted | Reduce batch_size or use a smaller model |
| `No GPU detected` | CUDA not installed | Install a CUDA toolkit matching PyTorch |
| `Version mismatch` | PyTorch/CUDA incompatibility | Reinstall PyTorch with the correct CUDA version |
| `Import error scvi` | Missing dependencies | `pip install scvi-tools[all]` |

**Matching PyTorch to CUDA.** Two shell commands show the CUDA version: `nvidia-smi` and `nvcc --version`. The PyTorch install command then differs only in the last part of its index URL.

```bash
# CUDA 11.8
pip install torch --index-url https://download.pytorch.org/whl/cu118
# CUDA 12.1
pip install torch --index-url https://download.pytorch.org/whl/cu121
# CPU only
pip install torch --index-url https://download.pytorch.org/whl/cpu
```

**Watching GPU memory.** The reference clears the GPU cache between models with `torch.cuda.empty_cache()`. It monitors usage with two readings: allocated memory, from `torch.cuda.memory_allocated()`, and cached memory, from `torch.cuda.memory_reserved()`. Each value is divided by 1e9 and printed in gigabytes.

```python
import torch

torch.cuda.empty_cache()

print(f"Allocated: {torch.cuda.memory_allocated() / 1e9:.2f} GB")
print(f"Cached: {torch.cuda.memory_reserved() / 1e9:.2f} GB")
```